# Decision guide: planning shell work with async tools

These questions apply to Claude Managed Agents sessions with async tools (beta, header `managed-agents-2026-04-01`), where scripts started by the agent run commands through `bash` calls.

## Will more scripts give more shells?

In a cloud environment, no. Every script of a thread shares that thread's shell, and the server can make a `bash` call wait for the running one to end, including one from another script. A call that is waiting for your confirmation doesn't occupy the shell, so calls made after it can run ahead. In a self-hosted sandbox, several `bash` calls can be open at once, and the choice of shell for each belongs to the worker.

## Set state once, or in every call?

Choose every call in a cloud environment. Environment variables and the working directory can persist from call to call and from script to script, but a shell restart can happen at any time.

## Foreground command or background process?

In a cloud environment, the two differ in how they affect status. A thread stays `running` while the server runs a call, as it does while a script computes or the agent responds, even when some other call waits on you. A process left in the background has no such effect. The session goes idle only when no thread is `running`, so it can be idle while that process still works.

Its lifetime is uncertain in both directions. It can survive the call's timeout or an interrupt, and it can stop after the sandbox goes a few minutes without calls, even while a script is open.

## Is there a new status to watch?

No. Async tools add no status, stop reason or event type. They move the points at which a thread's status changes.